**After the retry, which id does the final MCP result carry? I assumed it answers the original request.**

It carries the retry's id. In the ephemeral workflow of MCP SEP-2322 (Multi Round-Trip Requests, created 2026-02-03), the `input_required` response already terminated the original request, so the server finishes the retried call instead. Once it has all the input it needs, it returns `"resultType": "complete"`, the `content` array and `"isError": false`. For a first call with id 2 and a retry with id 3:

```json
{
  "jsonrpc": "2.0",
  "id": 3,
  "result": {
    "resultType": "complete",
    "content": [
      {
        "type": "text",
        "text": "Current weather in New York:\nTemperature: 72°F\nConditions: Partly cloudy"
      }
    ],
    "isError": false
  }
}
```

This is the design as accepted in the SEP; the current MCP specification is authoritative.